Priya runs support agents for a bicycle retailer. Every Friday she skims finished sessions and pastes lessons into a shared notes file, hoping next week's agents stop repeating the same mistakes. She wants that job to happen without her.

The Claude Cookbook recipe "Dreaming with a dynamic workflow" (November 2026) covers this for Claude Managed Agents. It builds a small working "dream" for agents, meaning a process that goes back over past work and keeps what was learned. A Managed Agents dynamic workflow reads finished sessions and distills them into a wiki-style memory store. Future sessions mount that store read-only, so they can consult it without changing it. The workflow can run every night from cron, which replaces Priya's weekly copy-and-paste routine with a scheduled job.